The `url` field that `navigate` receives in a driver for Claude's beta browser toolset (Python and TypeScript SDKs) is the text as Claude wrote it. Any cleanup that a URL policy does while checking stays inside the policy, so the driver can get an address with no scheme. Anthropic's example handles this in both places. Its check adds the prefix:

```python
with_scheme = url if SCHEME_PREFIX.match(url) else f"https://{url}"
```

`SCHEME_PREFIX` is a regular expression that detects a leading scheme. The example's `backend.goto`, which opens the page, likewise adds `https://` to a URL that doesn't start with one.